Users who need help with Westlaw Deep Research in Claude can write to cocounselsupport@tr.com, and those looking for written guidance can read the documentation at https://legal-mcp.thomsonreuters.com/docs/connector-guide. These are the support address and the documentation link given for the CoCounsel Legal connector, an external plugin in the anthropics/claude-for-legal repository.